A finance analyst wants a dashboard of Zoom costs and usage, and the developer building it plans to request scopes ending in `:admin`. He needs to know which billing calls offer that suffix at all.

Only five do. The granular scopes reference in the Zoom plugin, part of Anthropic's knowledge-work-plugins repository, lists an `:admin` OAuth scope next to `:master` for these Zoom Billing endpoints:

- Get account plan information: `billing:read:plan_information`
- Get invoice details: `billing:read:invoice_details`
- Get billing information: `billing:read:billing_information`
- List billing invoices: `billing:read:list_invoices`
- Get plan usage: `billing:read:plan_usage`

All five are read calls, so he can request, for instance, `billing:read:plan_usage:admin`. Every other Billing endpoint in the reference appears with a `:master` scope only, including read calls such as Download an invoice file.